# Design note: a Claude Code mod's interface depends on where it runs

A Claude Code mod can't assume that a pane, toast or hotkey behaves identically in every session. These are the differences to design around.

**Panes may not be placed.** A call to `$.ui.open` can run without a pane appearing. Its result has an `isPlaced` field, and when that is `false`, the beginning of `reason` explains it. `unasked below` is resolved by opening the pane from a command or a button, or by using a wider terminal. `no-surface` means there is nothing attached to draw on, which is the case in a `claude -p` run or an Agent SDK run. A `command.run` hook that meets `no-surface` should return `{ text }` in place of the pane.

**Toasts differ by renderer.** In an interactive terminal session, a notification from `$.ui.toast` follows different rules in the two renderers:

| | Classic renderer | Fullscreen rendering |
| :- | :- | :- |
| How a toast is lost | A newer toast from the same mod can take its place | At most three are drawn at a time, so one can time out undrawn |
| Debug log line ends | `gave way, cut short` (was showing) or `gave way, unseen` (never appeared) | `left the stack, never drawn` |

The classic renderer also places a toast as a single line at the right under the prompt, led by the mod's name, rather than as a box at the top right. One rule serves both renderers: when a mod has several messages to deliver together, it puts them in one toast.

**Hotkeys are absent in the VS Code extension.** Buttons drawn there have none, so users click a button or press Enter on it once it has focus.